**Q: Claude in Chrome keeps going without asking me before each step. Is that a bug?**

It's the default behavior of the Cowork side panel, the version of the Claude in Chrome side panel that runs as a Claude Cowork session. That panel starts in a mode called "Automatically approve." In this mode Claude works continuously and pauses only when an action needs your approval, so you won't be prompted at every step.

You get the Cowork side panel on Pro, Max, Ultra, and Team plans. On Enterprise plans you get it where an admin has enabled Claude in Chrome and Cowork in the cloud.